**When a Claude Code allow rule like `Bash(pnpm dlx *)` has no effect**

An allow rule such as `Bash(pnpm dlx *)` can run any package at all, and a rule such as `/usr/bin/npm run:*` is a path form of one that was already being ignored. From the November 17, 2026 release, Claude Code 2.1.327, more rules of the first kind, along with path or version forms of previously ignored rules, were set aside and the safety check decided those commands. This happens in auto mode.